A prefilled response, or prefill, is text that a developer supplies in the last assistant turn of a Claude API request as the start of Claude's reply. Prefilled responses on the last assistant turn are no longer supported starting with Claude 4.6 models and Claude Mythos Preview. An integration that relies on prefill has to migrate to an alternative approach when it adopts these models.